**A battery startup eyes the research discount**

The head of R&D at a battery startup manages nine chemists, most of them with doctorates, who spend their days on experiments. A former university colleague mentioned getting free Claude seats for her lab, and he figures that his team does science too.

The offer she described is the Claude Team plan for scientists, a discounted Team subscription for academic and non-profit research groups. It isn't the right fit for for-profit companies, contract research organizations, or industry R&D teams. His startup is a for-profit company with an industry R&D team, so the scientific nature of the work doesn't qualify it. Applicants have to be principal investigators or equivalent at accredited universities or nonprofit research institutes.

He should look at the standard Claude Team and Enterprise plans, which he can compare at claude.com/pricing.